**One-off prompts versus repeated prompts**

Sending a long prompt to the Claude API a single time gains nothing from caching: the write costs 25% more than normal input, and no later request recovers that. The result flips as soon as a second request begins with the same text within five minutes. That one read already makes the total cheaper, and additional reads widen the savings. The repeated opening must also reach the model's minimum length, 512 tokens on Claude Opus 5.5. Those are the conditions under which prompt caching is worth using.